The Rootly MCP server, which gives AI agents access to the Rootly incident management platform, includes tools for catalogs, forms and configuration. Its Claude marketplace listing shows these ten among its tools:

```
create_catalog
create_catalog_entity
create_cause
create_custom_field
create_custom_form
create_dashboard
create_environment
create_form_field
create_form_field_option
create_form_set
```

Every one of the ten names starts with `create_`. Two of them refer to catalogs, and four contain the word "form."